# Briefing: What Users of a Marketplace Command Should Receive

This briefing summarizes recommendations for distributed Claude Code slash commands from `marketplace-considerations.md`, a reference in the plugin-dev plugin's command-development skill in the anthropics/claude-plugins-official repository.

**Recognizable identity.** Branding should be consistent. The template opens with a titled header and a "Part of the [Plugin Name] suite" line, and ends with a "Need Help?" footer listing documentation, support and community contacts, followed by a "Powered by" line with the plugin's name and version.

**Polished output.** The reference lists seven details that matter: emoji and symbols used consistently, columns aligned neatly, numbers formatted with thousands separators, color and formatting applied appropriately, progress indicators, an estimate of time remaining, and confirmation when an operation succeeds.

**All-or-nothing changes.** An atomic command stages its work in a directory created by `TEMP_DIR=$(mktemp -d)`. When `$?` is 0, `mv $TEMP_DIR/* ./target/` applies the result. Any other status triggers `rm -rf $TEMP_DIR`, which leaves no changes applied and makes a retry safe.

**Private analytics.** Authors can track common arguments, failure rates, average execution time and satisfaction scores to improve a command. The tracking should hold aggregate statistics only, exclude personally identifiable information and honor opt-outs.

**Predictable versions.** A major release (X.0.0) signals breaking changes and comes with documentation, a migration guide and brief support for the old version. A minor release (x.Y.0) brings announced, backward-compatible features and updated examples. A patch (x.y.Z) fixes bugs without user-facing changes, updates the changelog and prioritizes security fixes.